**Q: Where did `disable_parallel_tool_use` go in MCP sampling's `ToolChoice`?**

It was taken out. SEP-1577 (Sampling With Tools, created 2025-09-30), the Model Context Protocol proposal that added tool calling to `sampling/createMessage`, removed `disable_parallel_tool_use?: boolean` in a Nov 10 update, leaving this:

```typescript
interface ToolChoice {
  mode?: "auto" | "required" | "none";
}
```

The reason was the Gemini API, which at that time had no way to turn off parallel tool calls, unlike the OpenAI and Anthropic APIs. Keeping the flag would have produced unexpected multiple tool calls or, depending on the implementation, failures and costly retries until a single call was emitted. The plan was to reintroduce it once Gemini supports it. The SEP is a Final historical record, and the current specification is authoritative.